**Where in the call chain does WithRawResponse belong?**

*Someone mentioned `WithRawResponse` for seeing what the Claude API sent back over HTTP. I assumed it's tacked onto the end, after `Create(...)`. Is it? Anthropic C# SDK.*

It goes near the front, directly after the client and before `Messages`: `client.WithRawResponse.Messages.Create(...)`. Called that way, `Create` returns the HTTP response instead of the parsed message, which lets you read the response headers and the request id.

```csharp
using var response = await client.WithRawResponse.Messages.Create(new MessageCreateParams
{
    Model = "claude-opus-5-6",
    MaxTokens = 1024,
    Messages = [new UserMessageParam { Content = "Hello" }],
});

Console.WriteLine(response.RequestID);
```

Headers are read from that object with `TryGetHeaderValues`, and `await response.Deserialize()` gives you the usual `Message` when you need it.